The attachment point of a Deny policy against long-term Amazon Bedrock bearer tokens (API keys that call Claude without request signing) sets which tokens get blocked. Two placements give very different reach:

- **On one IAM user**, the policy blocks the tokens of that user and nobody else's.
- **On a member account in AWS Organizations**, applied as a service control policy (SCP), it blocks the tokens of all IAM users in that account, new users included.

In either place it stops long-term tokens from being used, not from being generated.